**Glossary of Compliance API pagination terms**

These terms describe how Anthropic's Compliance API splits results into pages.

**Cursor pagination.** The scheme for activities, chats, and chat messages. Responses return `first_id` and `last_id`, and requests accept `after_id` or `before_id`, never both at once.

**`after_id`.** Set it to the response's `last_id` to move to the next page in result order. On the Activity Feed, that page contains older entries.

**`before_id`.** Set it to `first_id` to return to the previous page.

**Sort order.** The property of an endpoint that gives a page direction its meaning in time. Activities sort newest first, while chats and chat messages sort oldest first.

**Page-token pagination.** The scheme in which a response's `next_page` is sent back as `page`. It covers organizations, projects, project attachments, users, roles, role permissions, groups, and group members, each with an endpoint-specific order. It also covers local and remote sessions (newest first) and session messages (oldest first by default). Files use neither scheme, since they are fetched one at a time by ID.

**Opaque string.** What every cursor and token is. The internal format is unstable, so pass the value back untouched; parsing it will break without notice.

**`has_more`.** The stop signal in both schemes. Local and remote session endpoints omit it, and paging there ends when `next_page` is `null`.

**Walk.** One pass through the pages. On the local session messages endpoint, a walk's tokens expire 24 hours after its first page; finish or resume before then, or begin again without `page`. The local session list accepts an older token but re-evaluates it against the current retention boundary and can skip sessions, so those walks should also complete within 24 hours.